**My editor autocompletes `systemTools` and `systemPromptSections` on the `getContextUsage()` result, but they never show up at runtime. What am I doing wrong?**

Nothing on your side. In the TypeScript Agent SDK, the `SDKControlGetContextUsageResponse` type declares three optional fields that are absent from the actual `getContextUsage()` response: `deferredBuiltinTools`, `systemTools` and `systemPromptSections`. They exist in the type definition, but the response doesn't include them.

For category-level totals, read the `categories` array instead. On Agent SDK v0.3.304 or later its rows carry an optional `id`, and the listed values include `system_prompt`, `system_tools` and `system_tools_deferred`.